During testing at a garden-centre group, Amara notices that some failed replies show staff a clear message, while a dropped API connection leaves the chat window hanging with nothing shown. She asks why the two failures look different.

In `merchant_agent_runtime`, the merchant agent's Messages API loop in Anthropic's `commerce-agents` repository, they take different paths. Three cases are handled inside the loop: a turn the model declines, a turn past the context window, and a turn that showed nothing. Each of these ends with an `error` event carrying a plain notice. An API error or stream error is not converted that way; it propagates out of `stream_turn`, the method that streams a turn. The host application has to catch it and emit an `error` event itself. `examples/demo_common/host.py` shows how, and Amara's server is missing that step.